Agent-loop efficiency means cutting a multi-turn agent's latency on the Claude API through fewer model calls and through calls that overlap. The number of calls is often the dominant term in such an agent's total wait. Each call pays its own time to first token (TTFT), the delay before output begins, so removing one call removes one of those delays.